Rosa runs a landscaping company and wants one monthly report that combines her books, her sales pipeline and her card payments. She wonders how Claude decides where each number should come from, and whether it will work through her tools one after another.

The report-builder skill, part of Anthropic's small-business plugin in the anthropics/knowledge-work-plugins repository, answers both questions in its data sources reference file, `reference/data_sources.md`. That file is a metric-to-connector mapping: for each kind of number, it names the connected tool that supplies it. Revenue comes from the accounting ledger, for example, and deal counts come from HubSpot.

The file also sets the order of work. Its instruction to Claude is "Pull everything in one parallel batch; never serially." For Rosa's report, the requests to her ledger, her CRM and her payment processor are meant to go out together.